Whether you reach Claude through AWS, Google Cloud or the Claude API itself, there is a beta route to reusable, versioned agents. The AWS routes are Claude Platform on AWS and Amazon Bedrock, where some agent-setup behavior differs. The Google route is Claude Models on Google Cloud (Anthropic managed). The product on all four platforms is Claude Managed Agents, in beta on each, and its beta header is `managed-agents-2026-04-01`.